**Q: Migration checklist, please. Going from Claude Opus 4.8 to Claude Opus 5: what can stay, and what should I retest?**

Your prompts can largely stay, since Claude Opus 5 performs well out of the box on existing Claude Opus 4.8 prompts. Two kinds of tuning deserve a second look:

1. **Effort defaults.** Effort controls how much the model thinks. If you carried your levels over from a prior model, re-run an effort sweep, meaning you compare the levels on your own evals.
2. **Vision workarounds.** Re-validate any prompt-side tricks you tuned to help prior models with images. Claude Opus 5 is strong on charts, documents and diagrams, so those workarounds might no longer be needed.